**Q: Am I right that answering the question at the end of a Claude for Manufacturing bid recommendation doesn't commit me to a supplier?**

Yes. The `supplier-quote-request` skill hands the recommendation back to the buyer with a next-step question: *"Pursue <supplier>, look into the alternatives, or ask the suppliers to clarify?"*, where `<supplier>` stands for the supplier's name. Whichever of the three options you pick, the skill treats it as a preference about what to do next, never as a selection or an award. The question appears on the comparison page directly after the provisional recommendation, and the reply ends with it as well.